A reviewer at a car-rental company is asked to approve a small release script and wants to know what it takes for granted. The script is the Python tutorial client for async tools in Claude Managed Agents, a beta feature (header `managed-agents-2026-04-01`) that keeps an agent reachable while a slow custom tool works.

Her checklist has three lines, one for each assumption that the tutorial client makes:

1. The agent calls `deploy` once.
2. There is no budget.
3. No other call waits on the client.

The event loop shows how narrow the design is, since the only tool event that it matches is this one:

```python
case "agent.custom_tool_use" if event.name == "deploy":
```

If the rental team plans several deploys, a budget or a second tool that needs the client's answer, the program is outside what it was written for. It also skips permission checks, so it suits only tools on `always_allow`.